**Elapsed-time clock: content and position**

The elapsed-time clock is text an application adds to a Claude API conversation so the model knows how much time the task has used, stated against any limit that applies. Its position is after the newest user message. Updating it by rewriting earlier content is ruled out, because the cached prefix, the unchanged start of the prompt that caching reuses, would stop matching. Some models treat harness text inside or straight after a tool result as a possible prompt injection, so check the target model's migration notes first.